The built-in browser, a panel in the Claude desktop app where Claude works on websites, is set up by choosing it as the preferred browser in Settings. After that, ask Claude to use a website. The first time Claude acts on a given site, three choices appear: allow it once, allow it always for that site, or deny it. Auto mode is the exception, since in Auto mode Claude acts on most sites without asking first.